Receiving one chosen participant's video from Zoom RTMS involves a request, a pair of subscriptions and a setting. The request is `VIDEO_SUBSCRIPTION_REQ`, sent with that participant's `user_id`; sending another one replaces the stream selected before. The subscriptions are to `PARTICIPANT_VIDEO_ON` and `PARTICIPANT_VIDEO_OFF`. The setting, according to the RTMS media-types reference in the partner-built Zoom plugin for Claude, is a video `data_opt` of `VIDEO_SINGLE_INDIVIDUAL_STREAM`.